A backend engineer is reading through Anthropic's computer-use-best-practices demo in the claude-quickstarts repository. He wants to see what each of the agent's tools does by triggering it himself, without writing a task and waiting for the model to choose that tool.

The demo ships a tool panel, one of its dev UIs (developer interfaces). It is started with:

```bash
python -m uvicorn dev_ui.tool_panel.server:app --reload
```

The panel lets a user call each tool by hand without the model in the loop. The demo's `first-run` skill, a file of instructions for Claude to guide a new user's first run, offers the panel as one of two follow-ups after the browser-only task and the trajectory viewer. The other follow-up is trying the desktop tool.